**The session tool runner and async tools**

The session tool runner, like `EnvironmentWorker`, serves tool calls in Claude Managed Agents (beta). Update whichever one you use to the latest version before you turn on async tools, the session setting that lets the agent keep working while its calls run. For how many calls run at the same time, look at their `max_concurrent_calls` option, written `maxConcurrentCalls` in TypeScript and `MaxConcurrentCalls` in Go.